A junior engineer at a fitness studio has inherited the code for its online classes. He cannot tell what stages a video call passes through, so he doesn't know where cleanup belongs.

The code uses the Zoom Video SDK UI Toolkit, a ready-made video interface. According to the ui-toolkit skill of the partner-built Zoom plugin in Anthropic's knowledge-work-plugins repository, the toolkit wraps Zoom's Video SDK internally, and a session follows this lifecycle: Join → Active → Leave/Close → Destroy. The user joins, the session is active, the user leaves or the session closes, and the toolkit instance is destroyed last.

Cleanup therefore sits at the end of that flow. The skill's minimal example ties the stages together:

```javascript
uitoolkit.joinSession(document.getElementById("container"), config);
uitoolkit.onSessionJoined(() => console.log("Joined"));
uitoolkit.onSessionClosed(() => uitoolkit.destroy());
```

The skill says always to call `destroy()` on cleanup.